**My plan for resetting a memory store on Bedrock was to delete it and then make a fresh one under the same ID so my config doesn't change. And if something goes wrong I can restore it, right?**

Neither part of that plan works. On Amazon Bedrock, the Claude API's beta endpoint `DELETE /anthropic/v1/memory_stores/{memory_store_id}` removes a memory store permanently: there is no undoing the deletion. The ID is also retired, since no other memory store can take the ID of a deleted one. A replacement store will therefore carry a different `memstore_...` ID, and any configuration that names the old ID will need the new value.